A consultant wants Claude to research without interruptions in the morning, but she wants a say over each step when it touches client emails later.

The permission setting in Claude's message box controls this. With Auto, Claude keeps working without asking about each step, and automated safety checks run before most actions. Auto is rolling out as the default on Pro, Max, Ultra, and Team plans. With Manual, Claude asks before taking actions and she chooses whether to allow each one. Manual is the default on Enterprise plans, except in the Cowork side panel in Chrome.

The setting applies to the whole conversation and can be changed at any time, so she can switch to Manual before the emails. For work with real consequences, like sending messages or changing important files, she should stay close and review what Claude does. She can stop or redirect it while it works.